**Decision Study: Why Reversia Chose Claude Despite the Cost**

Reversia sells store translation to Shopify merchants. When its team decided to rebuild the translation layer on a large language model, it had to pick a provider. Anthropic's case study on the company records how the choice was made.

**What was tested?** The team ran a structured benchmark that covered multiple providers. Each model was evaluated side by side with the others, on real merchant content and across multiple language pairs.

**Which criteria counted?** Reversia scored four things: translation quality, contextual understanding, tone consistency, and the ability to handle glossary rules (merchant-defined translation instructions) and HTML structure. Claude placed first on every one of the four. The case study does not name the version benchmarked, though Reversia went on to run Claude Sonnet 4.6 as its primary translation model.

**How was price weighed?** Co-founder Anatole Rozan acknowledged the trade-off: "It's overall more expensive than some alternatives, but we haven't found anything better to this day." He tied the decision to the nature of the business: "For a product where translation quality is the entire value proposition, that's what matters."

**What do merchants pay?** Rozan's remark compares Claude with alternatives that Reversia could have built on. The price to merchants is a separate comparison, made against traditional per-word translation rates. Reversia bills a flat monthly subscription, and the company estimates that this comes to 70–80% less than traditional pricing for a typical store.